Never printing a customer's full address is a hard limit, and according to the answer key of the anthropics/single-agent-loop-kit support-desk example, the place for it is the tool. In the starting system it is the only rule of a subagent whose whole prompt is three lines covering three API calls. With no procedure that would justify a skill, that subagent should end up as tools and nothing more. It is the `account` subagent, with the planted verdict `fold`.